**Picking the starting model for new Claude Code sessions**

From Claude Code v2.1.236 onward, the model that a new session starts on by default can be set through an environment variable, `ANTHROPIC_DEFAULT_MODEL`. Earlier versions do not meet the variable's requirement. Adding it under the `env` key of `~/.claude/settings.json` makes Claude Code read it directly from the file, no matter how `claude` was launched. Swap the placeholder for the model you want.

```json
{
  "env": {
    "ANTHROPIC_DEFAULT_MODEL": "your-model"
  }
}
```